**`identity_token_provider` across the Anthropic SDKs**

`identity_token_provider` is the Python SDK option that supplies an identity token, such as a Microsoft Entra access token on AKS, for Workload Identity Federation with the Claude API. Given it, the SDK performs the exchange at `POST /v1/oauth/token` and runs the refresh loop. Where the option accepts a token provider, that provider is called again on every refresh. Other SDK languages name it differently:

| SDK | Name |
|---|---|
| TypeScript | `identityTokenProvider` |
| PHP | `identityProvider` |
| C# | `IdentityTokenProvider` |
| Go | `option.WithFederationTokenProvider()` |
| Java | `IdentityTokenConfig` |
| Rust | `.identity_token()` |